`include_archived`, `created_at_gte` and `created_at_lte` are the parameters of ListMemoryStores (`GET /v1/memory_stores`) in Claude Managed Agents (beta). The operation lists memory stores, the workspace-scoped containers of memory that persists across sessions. `created_at_gte` sets a lower bound on creation time and `created_at_lte` sets an upper bound. `include_archived` controls whether archived stores appear in the results; an archived store is one that no longer accepts writes or attachment to new sessions but can still be read through the API.